After finishing the monitoring text, a protocol writer at an academic center sees the next heading and asks what belongs under it and how long it should be. Section 10.1.8, Quality Assurance and Quality Control, of the NIH/FDA clinical trial protocol template in the clinical-trial-protocol skill from Anthropic's healthcare repository is meant to briefly describe the plans for quality management. The template defines quality management as "the system for assessing the quality of processes within a system." It encompasses two parts, quality assurance (QA) and quality control (QC), so her text should address both. The template's examples show the difference: correcting procedures that are not in compliance with the protocol is a QA issue, while correcting errors in data entry is a QC issue.